**`end_user_invite_requested` (Claude Compliance API)**

`end_user_invite_requested` is a compliance activity in the feed served by `GET /v1/compliance/activities`, part of the Claude Compliance API. It records that a non-admin member submitted an invite request for a new organization member. The `invitee_email` string gives the address of the person to be invited. The record also has an `actor` and optional `id`, `created_at`, `organization_id` and `organization_uuid` fields.

```json
{
  "type": "end_user_invite_requested",
  "invitee_email": "new.member@example.com"
}
```